**Troubleshooting a broken Claude Code configuration**

When Claude Code's configuration is broken and needs diagnosing, start the tool in safe mode. The way to request it depends on the launch. If the command includes `--bg`, the right choice is the `--safe-mode` flag. Otherwise the environment variable `CLAUDE_CODE_SAFE_MODE=1` turns it on. Safe mode does not switch off everything, because part of the managed configuration remains active.